**Path 1 in the zoom-mcp skill: semantic search and meeting assets**

Semantic search and meeting assets is the first retrieval path in the zoom-mcp skill of the partner-built Zoom plugin for Claude. It fits a user who starts from content, a topic, or a time range. Two Zoom scopes are prerequisites:

```text
meeting:read:search
meeting:read:assets
```

The skill also lists Zoom AI Companion features, such as Smart Recording and Meeting Summary, which need to be enabled for useful recap data.